A `claude_artifact_published` activity from the Compliance API (GET `/v1/compliance/activities`) describes the publish with several fields. `artifact_type` is a string giving the kind of artifact, such as code, html or react, and `claude_published_artifact_id` identifies the published artifact. Two fields are optional and nullable: `claude_artifact_version_id` names the version that this publish recorded as live, and `is_redeploy` is true when the publish updated an existing artifact and false when it created the artifact.